Data tables, summaries, and concise explanations built from Oxford Economics sources are among the outputs that a Claude user can generate with one marketplace plugin, along with report-backed analysis, assumptions, risks, and conclusions. That list of uses comes from the plugin's own listing, and the plugin in question is the Oxford Economics MCP connector.